**IT said our organization's ID changed, and Claude Desktop made copies of my Cowork tasks. A reminder in one of them hasn't arrived. Is it gone?**

It's waiting, not gone. Reminders are the follow-ups that you can ask Claude for in a Cowork task when your organization deploys Claude Desktop with its own model provider. When the app copies your tasks because the organization's ID changed, a reminder in a copied task holds until you've sent a message in that task. Open the copy and write something to Claude there. The usual conditions still apply after that: a reminder in a task on your computer comes only while Claude Desktop is open.